**Closed custom tool calls in Claude Managed Agents**

A closed call is a custom tool call that ended before your application ran the tool, for example because an interrupt closed it during approval. A Claude Managed Agents client should skip any such call. Two signs show that a call is closed: it has a result that your client didn't send, or its thread has ended. Check for both before acting on an `agent.custom_tool_use` event.